**Why a federated Claude API token can expire sooner than configured**

Suppose a federation rule uses the default lifetime of 3600 seconds and the assertion (the JWT being exchanged) has 300 seconds of validity left. The cap on the minted access token is then 600 seconds, since the Claude API applies `max(60, min(this value, 2 × remaining assertion validity))`. The cap never drops below 60 seconds. In that formula, "this value" is the rule's `token_lifetime_seconds`, an optional field whose allowed range is 60 through 86400.